An IT coordinator at a school district dreads each model release, because he expects to revisit dozens of Slack channels and update the model that new Claude conversations begin on.

Claude Tag removes that chore when a channel's default model is set to a family, such as Sonnet or Opus, instead of an exact version. A family default tracks the family over time. Once the organization receives a newer model in that family, fresh threads in the channel begin on it, and nobody has to touch the setting. He can set one by asking in the channel, for example `@Claude use Sonnet for this thread, and make it the default model for this channel.`, provided **Channel member edits** isn't set to **Block** there.